`Next()` drives the loop over a Claude Managed Agents session stream in the Anthropic Go SDK (beta namespace), `Current()` returns the event for the present iteration, and `Err()` is checked once the loop is over. What `Current()` hands back is an `anthropic.BetaManagedAgentsStreamSessionEventsUnion`, a union type that covers the different kinds of session events.

```go
stream := client.Beta.Sessions.Events.StreamEvents(ctx, session.ID, anthropic.BetaSessionEventStreamParams{})
defer stream.Close()

for stream.Next() {
    current := stream.Current()
    fmt.Println(current.ID)
}
if err := stream.Err(); err != nil {
    panic(err)
}
```